Claude Code is Anthropic's agentic coding tool. It understands your codebase, edits your files, runs commands, and integrates with the developer tools you already use, with the aim of helping you get things done faster. "Agentic" means that Claude Code acts as an AI agent: software that interacts with its environment and performs actions to complete a defined goal.